# Onboarding letter: how our service handles Resumable Messages

Welcome to the team. Our document drafting service enables Resumable Messages, and a few rules will save you time in your first week.

The feature is in beta and uses the beta header `resumption-2026-10-08`. We use it under our agreement with Anthropic (the Commercial Terms of Service are one such agreement) and the Beta Services section of the Service Specific Terms. It is offered on the Claude API, Claude Platform on AWS, Microsoft Foundry, Claude Models on Google Cloud in both the Anthropic managed and Google managed forms, and Amazon Bedrock. Bedrock excludes AWS GovCloud, and `bedrock-runtime` supports it through InvokeModel but not Converse.

You may already know how other Claude Platform features tell you to handle a particular stop. On a request that enables Resumable Messages, use the Resumable Messages steps for that stop, because they replace the others.

When a call fails, first ask which request of the turn it was. The token that resumes a turn arrives only when a response ends. A first request whose connection drops has therefore given you nothing to resume with, and you follow the error recovery steps for streaming messages.

A resuming request already holds a token. Send it again with that same token after a 429, any 5xx, a stream `error` event, or a response that never shows up. A 529 with the code `resumption_token_check_unavailable` belongs in this group too. Two kinds of error don't: a 400 with a `resumption_` code has a fix specific to that code, and a `thread_` code follows the thread error steps.